Three routes lead to an installed Claude Platform command-line tool, and the operating system narrows the choice:

- macOS, Linux or WSL (Windows Subsystem for Linux): a script fetched with curl.
- From source: `go install`.
- macOS: Homebrew.

The tool is `ant`, which developers use when getting started with Claude Managed Agents (beta). Through Homebrew, it comes from the `anthropics/tap` tap:

```bash
brew install anthropics/tap/ant
```